The `/v1/organizations/external_storage` endpoint of the Admin API, called with `GET`, finds your organization's existing External Storage records. Each one is Anthropic's record of a bucket for customer-owned storage in Enterprise Frontier Safeguards (beta). Reach for it after a registration fails with `storage_already_registered`, which means the organization registered that bucket before, and carry on with the `id` of the record you find.

```
GET /v1/organizations/external_storage
```